**Two lifecycles in the Model Context Protocol: revisions and features**

The Model Context Protocol (MCP) tracks two kinds of status. Its versioning guide labels each specification *revision* Draft, Current or Final. These labels describe the editorial maturity of a whole document. A revision can be Current while one of its messages or fields is headed for retirement, and the revision label gives no hint of that.

SEP-2596, the Specification Feature Lifecycle and Deprecation Policy, filled this gap. It is a Process SEP (a proposal about how the project works), created 2026-04-17 and now Final. It gives individual features their own states: Active, Deprecated and Removed. As a Final SEP it records the design as accepted, and the current specification and its changelog hold the authoritative requirements.

Keeping feature-level deprecation rules next to release versioning has precedent, and SEP-2596 names three cases. One is the Kubernetes deprecation policy and another is the Node.js deprecation cycle. The third is IETF practice such as RFC 8996, which deprecates TLS 1.0 and 1.1 within the TLS protocol family.

The two MCP lifecycles meet at one point, the clock. A feature's minimum twelve-month deprecation window is counted from the release of the specification revision, not from the date of the SEP that deprecated it. SDK authors and implementers already track revision releases, so the window is something they can observe without following a second calendar.

Anchoring on a *release* also keeps the policy independent of how revisions are named. SEP-1400 proposes replacing date-based revision identifiers with semantic versioning. That proposal concerns numbering, whereas SEP-2596 concerns how features inside a revision are retired. Since the window starts at a release rather than at an identifier, SEP-2596 applies unchanged under either scheme.